After a sync, a coworking space's shared folder seems to be missing a floor plan. It is there, hidden, because someone had named the upload with a leading dot and the Python job reused that name as the output path.

File downloads from the Compliance API (Claude Enterprise) carry every name as `Content-Disposition: attachment; filename*=utf-8''<percent-encoded filename>`, the RFC 5987 extended form, even for ASCII names. A script decodes `filename*` or reads the `filename` field from Get chat messages or Get file metadata. Either value is untrusted: keep only the base name, allow only filesystem-safe characters, and refuse names starting with `-` or `.`.

```python
import re

def safe_name(filename):
    base = filename.replace("\\", "/").split("/")[-1]
    if not re.fullmatch(r"[A-Za-z0-9_][A-Za-z0-9_. -]*", base):
        raise ValueError("unsafe file name")
    return base
```

With curl, `-J` (`--remote-header-name`) does not read `filename*`, so the name is given with `--output`.